Homeowners chatting with a landscaping estimator sometimes attach a yard photo partway through. The app also forces a pricing tool on certain turns and asks Claude to work harder on big jobs. Reuse of the long plant-and-labor guide comes and goes, although its text never changes.

Identical text is not enough for Claude prompt caching. When the cache behaves unexpectedly, verify that four things remain consistent between calls:

1. `tool_choice`
2. image usage
3. the thinking configuration
4. `output_config.effort`

Two of these explain much of the estimator's pattern. A change to `tool_choice` invalidates the cache, and so does a change in the presence or absence of images anywhere in the prompt. Either one requires a new cache entry to be created, so the turn that brings the first photo writes again. The developer should log all four per request and hold them steady where the product allows.